"Access problem, rotate the key" is the single tip that a climbing gym chain's admin console shows whenever Claude Platform's Compliance API turns a call away. Sometimes rotation works and sometimes nothing changes, because two statuses are being merged.

A **401 Unauthorized** concerns the key itself: it is not recognized, has been deactivated, or has expired. Re-enable or replace it, then resend.

A **403 Forbidden** has a different fix. Create a key that carries the missing scope (the named permission, such as `read:org_audit`), or switch to the right key type, then resend. A fresh key with the same scopes as before still lacks the missing one.

One caution applies to 403s returned by a project or file delete: these can instead be a delete refused by organization settings, which should be checked before blaming the key. Neither status is retried until its cause is fixed.